Nobody at the bike-share cooperative has touched the nightly job that summarizes repair tickets since a volunteer wrote it. A new maintainer finds this line in its settings and wonders how long the job will keep running:

```
claude-sonnet-4-5-20250929
```

That ID is Claude Sonnet 4.5. Anthropic announced its deprecation on September 30, 2026, and scheduled its retirement on the Claude API for November 30, 2026. The recommended migration target was Claude Sonnet 5.5, whose ID is `claude-sonnet-5-5`.

The maintainer should treat November 30, 2026 as the deadline for a job that calls the Claude API, change the ID, and run a night's tickets through the new model as a test. The request settings deserve a look too: on Claude Sonnet 5.5, `tool_choice` types `any` and `tool` returned a 400 error at launch.